`claude-opus-4-5-20251101` is the ID of Claude Opus 4.5, which is deprecated on Anthropic-operated platforms and accepts a prefill (a final `assistant` message that the model continues). In this `ant` CLI request, the prefill stops right before the answer's letter and `--max-tokens` is `1`:

```bash
ant messages create \
  --model claude-opus-4-5-20251101 \
  --max-tokens 1 \
  --message '{role: user, content: "What is Latin for ant? (A) Apoidea, (B) Rhopalocera, (C) Formicidae"}' \
  --message '{role: assistant, content: "The answer is ("}'
```

Claude Opus 4.5 writes the letter first, and the response reports `stop_reason` `max_tokens` with one output token. Raise `max_tokens` for a longer answer.